Creators on a crowdfunding site receive their money after a staff reviewer clears the campaign. The developer wants Claude to trigger payouts and asks what the payout code must do to be safe while a review is pending.

The review fits async tools on the Claude Messages API, where the application answers a slow call with a `tool_result` marked `status: "running"` and sends the outcome later. Claude goes on working in between, so for a risky step such as a payment, refund or deploy the application does two things:

1. It refuses the call until its own records show that the approval or check passed. Here, that is a row written by the reviewer.
2. It takes the step's values from its own records. The payout tool accepts a campaign ID, and the code looks up the creator's account.

Neither job is left to Claude's reading of a tool result.